**Q: Which fields show the IP allowlist in the Compliance API's effective organization settings, and which one tells me it's really in force?**

Two rows describe it. `ip_allowlist_ip_ranges` is a `string_list` that holds the ranges:

```json
{
  "name": "ip_allowlist_ip_ranges",
  "type": "string_list",
  "value": ["10.0.0.0/8", "203.0.113.0/24"]
}
```

The second row, `ip_allowlist_enabled`, answers your enforcement question. It is `true` only while two conditions hold together: the allowlist is turned on, and at least one range is active. An allowlist that is switched on with no active range does not report `true`, because these rows show the enforced state and not the last-stored configuration.